# Incident review: a vendor comparison that ran out of searches

**Summary.** A procurement assistant built on the Claude Messages API with `claude-opus-5-6` returned an incomplete comparison of several suppliers. Its web search tool was defined as:

```json
{"type": "web_search_20250305", "name": "web_search", "max_uses": 3}
```

**What we saw.** A `web_search_tool_result` block came back as an error with the code `max_uses_exceeded`. This is how the limit surfaces when search is called directly. For searches made from code execution, which is the dynamic filtering path on `web_search_20260209` and later, going over the limit ends the code execution run with an error.

**Cause 1: the cap was sized for lookups.** `max_uses` bounds the searches in one turn. A single-fact query typically needs 1–3, while comparative or multientity research can take 10 or more.

**Cause 2: a failed search used up a slot.** One of the three attempts had failed, and failures count against the limit.

**Cause 3: we assumed each request reset the counter.** The assistant also calls our own pricing tool. The request that returned its output had a last message containing only `tool_result` blocks, which continues the existing turn. A request that resumes after `pause_turn` does the same. Searches from earlier requests in the turn count against the cap, except those that ran from code execution through dynamic filtering.

**Actions.** We raised `max_uses` for comparison tasks and kept 3 for lookups.

**Open risk.** Another team is evaluating Resumable Messages, which is in beta. When a turn is resumed with a resumption token, `max_uses` applies to each request separately, so the turn's total can exceed the number set.